An organiser of stargazing weekends juggles three chores: converting briefing times for guests abroad, gathering sky data for the trip dates, and working out which browsers visit her booking page. She asks whether one Claude plugin handles all of them.

The IPGeolocation.io MCP Server, the official ipgeolocation.io plugin in the Claude marketplace, has a pair of tools for each chore:

```
get_timezone
convert_timezone
get_astronomy
get_astronomy_time_series
parse_user_agent
bulk_parse_user_agent
```

Timezone lookups and conversions come from `get_timezone` and `convert_timezone`, the second being the one for her briefing times. Astronomy data comes from `get_astronomy` and `get_astronomy_time_series`. For browsers she needs user-agent parsing, since a user agent is the text a browser sends to identify itself. That means `parse_user_agent`, or `bulk_parse_user_agent` for many strings, with this server's default cap of 1,000 items per request.